**An agent on our self-hosted Claude Managed Agents server shouldn't touch the ticket system anymore. I just deleted its MCP entry. Is its access gone now, or is there a tail?**

There is a short tail. Removing the MCP server entry from the agent stops your server from sending that agent's identity tokens, and archiving the agent has the same effect. Neither step cancels a token that has already gone out.

A token that was sent stays valid until the time in its `exp` claim, which is at most 5 minutes by default. During that window, whoever holds the token can act as the agent at its audience, the receiver that the token was signed for. With default settings, allow for up to 5 minutes after the last token was sent.